A `compaction` block with no summary (`content` is `null`) on a Claude API message thread, under beta threshold compaction, should not be replaced by your own summary while an async tool call is running. A thread started from your text doesn't contain the call, so its later results have no call to answer. Two options keep the call: sending the same request again, or sending the full conversation without `thread`. If `stop_reason` is `"refusal"`, choose the full conversation without `thread`.